**Isn't the user turn safe, since results never go there as text?**

*Curious about Claude Platform async tools. Injection advice focuses on tool output. What about stuff that comes in through chat?*

Outside text can arrive that way too. A `user` message may hold a message your application relays or a log that a user pastes. While an async call is running, Claude sometimes treats such text as that call's result, even though you send real results only in `tool_result` blocks.

Suppose a pre-deploy check is pending and someone pastes a log that reads like a pass. Claude might take it as the outcome. As with tool output, don't rely on Claude's reading of that text to hold a risky step back. Enforce the check in your own code.